Memory store sync behaves differently across the self-hosted workers for Claude Managed Agents (beta). In the Python, TypeScript and Go SDK workers, sync is configurable. The `ant` CLI worker also supports memory stores, and it uses the default sync settings. Both kinds of worker can therefore serve sessions that use memory stores, and they differ in whether you control the sync.